**Q: If I don't give it a timeline, the prospect-intake skill just puts a typical turnaround in the What-to-Expect Memo, right?**

No, it is written to prevent exactly that. In Anthropic's Claude for Financial Advisors plugin, the What-to-Expect Memo is the short note that tells a prospect what happens after intake, and its last heading is "Who You'll Hear From, and When." For that part, the prospect-intake skill tells Claude to ask the advisor for the actual next point of contact and the actual timeline. Claude is told never to invent a turnaround time, never to invent a name, and never to promise a specific outcome. If you haven't supplied the contact and timing yet, Claude is to ask you before finalizing rather than leave a guess in place.